**Completing freee operations by talking to Claude**

Finishing an operation in freee just by speaking to Claude, seeing data in whatever form the user prefers, and receiving advice are the three benefits described in Japanese on a Claude marketplace page. The phrase used for the first is 話しかけるだけで, meaning "just by talking to" Claude. These are claims of the listing itself, and they describe the freee plugin, which connects freee's products to Claude for data registration and analysis.